**Is the HTTP status in Claude Code's artifact proxy error coming from the artifact host?**

*Question:* Claude Code says `the proxy refused the connection to the artifact's content host (HTTP 502)`. So the artifact server is down and returned a 502, right?

*Answer:* No, the artifact host never answered. Claude Code fetches artifact content from `*.frame.claudeusercontent.com`. When you have a proxy set in `HTTPS_PROXY` or a related variable, Claude Code first sends that proxy a `CONNECT` request, which asks it to open a tunnel to the host. If the proxy refuses, nothing reaches the host at all. The status you see, whether 407, 403, 502 or another, is the proxy's answer to that `CONNECT`, so start your investigation with the proxy.